Two sets of instructions compete for the attention of an engineer updating a vineyard's harvest-planning agent from 0.17.0: the steps in the changelog bundled with the new server, and the upgrade procedure that Anthropic publishes for self-hosted Claude Managed Agents.

The published procedure wins and replaces the changelog's steps. It groups release-specific changes under "From" headings. The engineer starts with the first heading and stops after the one for the installed release, so an upgrade from 0.17.0 to 0.20.0 also takes in "From 0.18.0".

The changelog still has a job. In the new archive's `CHANGELOG.md`, the engineer reads the entry for every release later than the installed one. Those entries hold the less common changes, and they are the place to look for security fixes that call for replacing keys.